# Questions about cloud platforms and the `anthropic` Rust crate

**How does the Claude API Rust SDK reach a cloud platform?**
Through a dedicated client. The SDK, which is in beta, pairs each supported platform with a Cargo feature and places its client in `anthropic::platforms`.

**Where is a given platform's setup shown?**
In the crate's own code, at `src/platforms/<module>/mod.rs`, with the module's name in place of `<module>`.

**Which constructors pick up cloud credentials?**
The two named `from_env`: the platform's `Client::from_env()` and its `ClientBuilder::from_env()`. They locate the default AWS or Google credentials. `Client::builder()` makes no attempt to find any, so it is the wrong starting point for a program that expects default credentials to be discovered.

**What does an Amazon Bedrock client look like?**
Run `cargo add anthropic --features bedrock`, then build one:

```rust
let client = anthropic::platforms::bedrock_mantle::ClientBuilder::from_env()
    .region("us-east-1")
    .build()?;
```

**Will that client serve Claude Opus 5.6?**
No. Claude Opus 5.6 is available on `bedrock-runtime` only, and models in that position need the `bedrock` module in place of `bedrock_mantle`.

**A project targets Claude 4.6 or an earlier model on Bedrock. Which older crate version should it pin?**
There is no older Rust release to pin. Versions 0.0.x of `anthropic` are a community crate with a different interface, and the official SDK starts at 0.1.0. The fix is a header on the call: `.header("anthropic-version", "bedrock-2023-05-31")`. A call made with the `bedrock_mantle` module uses the same header name with the value `"2023-06-01"`.